Two Claude API requests with identical token counts can be billed differently when one of them sets a parameter that carries a premium over the standard rate. Since the counts give no hint of this, a reviewer profiling spend has to open the code that builds requests and look for such settings, then check the current Pricing page for their rates. The parameters are known as price modifiers, and examples include `speed` and `inference_geo`.